**When Claude Desktop downloads Cowork's workspace**

Cowork's workspace can be downloaded at one of two moments in Claude Desktop: in the background, or when the first task starts. Version 2.26454.0 (2026-10-06) moved the download to the background, with one exception tied to a managed configuration key. If a device on that release or later still fetches the workspace at the first task, the setting to check is `disableAutoUpdates`, because a value of `true` keeps the download out of the background.